**Code review question. A teammate's pull request adds the "Link your Claude organization" button, but the shades look eyeballed and I can't tell where the icon came from. Is there anything official to compare it against?**

Yes. Anthropic specifies the colors and the logo for that button in its OAuth apps documentation, alongside the button's HTML and CSS. You can check the pull request against all four: markup, styling, colors, and logo.

Look for the Linked billing entry among the buttons. Linked billing is the Claude Platform OAuth feature in which a customer links their Claude organization to your app so that you can bill Claude API requests to them. It is in beta and might not be suitable for production use, and its endpoints, parameters, and behavior can change during the beta.